**Planning memo: how finely to split access to one service**

*Scope: Bundle credentials in the Claude Tag API, a beta for Claude Enterprise organizations only.*

We want Claude to reach an inventory service across 12 path prefixes and 3 hosts. A credential that the API adds applies when a request matches both its `allowed_hosts` and its `path_prefixes`, so the sizes of those lists shape the plan.

| List | Entries allowed | Our need |
| --- | --- | --- |
| `allowed_hosts` | 1–100 | 3 |
| `path_prefixes` | Up to 8, each at most 128 bytes | 12 |
| `headers` (`bearer` type) | 1–16 | 2 |

Hosts and headers fit. The paths don't, and a request with 12 prefixes would come back as `400` with no error code.

**Option A: broader prefixes.** Merge the 12 into 8 or fewer. This uses one credential but matches more paths.

**Option B: two credentials.** Divide the prefixes between them. The cost is a slot: a Bundle takes new credentials until it holds 100, counting the ones that people added, and the next add returns `400` with `credential_limit_exceeded`. Ours holds 41, so there's room.

**Option C: restrict HTTP methods.** Someone proposed allowing only `GET`. The API has no such setting, and the credentials that it adds match any method over HTTPS on port 443. A method limit, like another port or extra JWT claims, makes a credential read-only to the API, which moves all edits to claude.ai.

**Recommendation:** Option B. Path prefixes don't replace the service's own permissions, so we also limit the secret at the inventory service.